**Zoom and Gong in the Common Room plugin**

*Q: I've set up a few sales tools before, so I assumed Gong is the server that comes included with the Common Room plugin for call transcripts and analysis. Is that right?*

No, the included server is Zoom. The Common Room plugin, a partner-built plugin in the anthropics/knowledge-work-plugins GitHub repository, has a connector category called conversation intelligence, written in its files with the placeholder `~~conversation intelligence`. Zoom, via MCP, is the included server for that category, and Gong appears as another option. You can still use Gong, because the placeholder refers to whatever tool you connect in the category. This connector is optional, and the call-prep skill is the one that uses it.